**One Bedrock project per EFS end customer**

Isolation between end customers under Enterprise Frontier Safeguards (EFS) means that each has its own Amazon Bedrock project and its own user profile, the record identifying it to Anthropic. A platform serving Claude never passes either one on to a different customer. For every new customer it makes a fresh project with the data retention mode `aws_review` and saves the returned ID and ARN. The AWS CLI command is `create-project`:

```bash
aws bedrock create-project --name example-co --data-retention mode=aws_review --region us-east-1
```